Research, requirements, design and planning all take place outside the code, and together they account for much of the product development lifecycle. Anthropic made that point on November 9, 2026 while stating that "Knowledge work is already underway." The statement referred to the use of Claude at JPMorganChase, which was then rolling Claude out to more employees beyond engineers.